**Turning on every skill after an upgrade**

After bumping dependencies, Tomasz found that his team's internal helper bot crashed on startup with a `ValueError`. He had used an asterisk to mean "give the agent everything we have":

```python
ClaudeAgentOptions(skills=["*"])
```

The Claude Agent SDK for Python made this a breaking change in version 0.2.129: wildcards (`*` and `:*`) in the skill names passed to `ClaudeAgentOptions.skills` began raising `ValueError` at connect time. Both `skills=["*"]` and `skills=["plugin:*"]` are rejected.

There are two replacements. One is the plain string `"all"`, which enables every discovered skill:

```python
ClaudeAgentOptions(skills="all")
```

The other is a `Skill(...)` rule placed in the `allowed_tools` option. Tomasz wanted every skill available, so he chose `skills="all"`, passed as a string with no list around it, and the bot connected again.